The `seen` set in the TypeScript reference custom tool loop for Claude Managed Agents (beta) holds the IDs of events to skip from then on. An ID enters it only once the event has `processed_at`. A `user.tool_confirmation` (an allow or deny answer for a tool call) that lacks `processed_at` is ignored entirely, because it is only queued and the server can still drop it.

```typescript
if (!("id" in event) || seen.has(event.id)) return;
if (event.processed_at) {
  seen.add(event.id);
} else if (event.type === "user.tool_confirmation") {
  return;
}
```